**Q: When Claude cites my document, do I get its paraphrase of the passage or the real wording?**

You get the real wording. In the Claude API, the citations feature attaches references to Claude's claims, and each reference includes a field named `cited_text`. That field holds the exact text from your document that supports Claude's statement.

For example, if you provide a PDF titled `earth.pdf` with citations enabled and Claude makes a statement about how the atmosphere formed, `cited_text` contains the passage from the PDF that backs up that statement. You can display it beside Claude's answer so that users can compare the claim with what the document actually says.